**January 31 and the two items an accountant needs most**

January 31 is the deadline for 1099 filing, and any contractor without a W-9 on file holds that filing up, which is why a list of W-9s still to collect ranks so high. Ranked alongside it is a note about payment processors, since someone paid solely via PayPal or Stripe might already receive a 1099-K and the accountant must judge whether a 1099-NEC is required as well. The `tax-season-organizer` skill in Anthropic's small-business plugin names these two items as the most important parts of the 1099 package it has Claude prepare.